Halfway through recreating a lost folder from nothing, a developer at a solar panel installer stalls. The directory exists and the token is stored, but the two servers behind the quoting assistant still have no certificates.

When `data/` is rebuilt without a backup for a Claude Enterprise MCP tunnel on Docker Compose, the next move depends on who supplied the certificates and on the host:

- **Your own certificate authority (CA):** copy it on the first host with the command from certificate setup.
- **Your own server certificate:** use the copy command on any host.
- **A CA that setup created:** run setup with a new token on the first host.
- **An added host:** copy the certificate from the first host instead, unless you use your own server certificate.

This company's CA came from setup, so its first server runs setup with a new token and its second copies. Research preview tunnels need release 3.0.0 or later.